**Can a company pay for Claude to recommend its connector?**

No. Advertising, paid placements, and sponsored rankings don't exist for Claude's connectors, the MCP servers that link Claude to apps and services, and Claude accepts no payment for recommending a connected app. What determines the order of listings is how much connectors are used, much as in other app stores. This usage-based ranking is how the Connectors Directory orders its entries.